**Pre-launch checklist: is your Claude Platform integration ready for refusals?**

Before shipping a feature that calls the Claude API, work through these four checks. Throughout, a *refusal* means a request that the model declined, and a *fallback model* means another model that takes such a request over.

1. **List every place where a refusal can reach you.** Refusals show up in batches, in threads, in compaction and in Managed Agents. For each of these that your feature uses, read how the refusal appears there in Anthropic's refusal responses reference. The same reference gives the fields of a refusal and says when it arrives.

2. **Decide what each category means for your product.** Every refusal category value has a documented scope and documented handling advice in Anthropic's refusal categories reference. Write down, value by value, what your code will do.

3. **Match the categories to the models you call.** Next to each value, the categories reference names the models that return it. If the feature runs on Claude Sonnet 5.6, look for the values listed for Claude Sonnet 5.6. Repeat the lookup for any other model in your configuration.

4. **Confirm that your backup model is eligible.** A refused request can be picked up by a fallback model, and Anthropic's fallback models reference states which models can do that. Check your choice against it before putting a model ID in a fallback entry.

One extra check applies to requests that use fast mode with `speed: "fast"`. To see which speed ran, read `usage.speed`. In a stream, that field keeps the value from the first event, and no field reports the speed of a fallback model that takes over later, so don't build a dashboard on the assumption that one does.